`config` on a self-hosted environment in Claude Managed Agents (beta) contains the type and nothing more:

```json
{"type": "self_hosted"}
```

The `networking` and `packages` settings do not apply to this environment type. A self-hosted environment also places no limit of its own on the `web_search` and `web_fetch` tools. Those two tools can still be turned off or restricted by domain, but that is configured in the agent toolset rather than in the environment.